**Self-check: predict what the Anthropic TypeScript SDK sends**

Read each case, decide what happens, then compare with the answer.

**1. An endpoint without a typed method**

```typescript
await client.post("/some/path", {
  body: { some_prop: "foo" },
  query: { some_query_arg: "bar" }
});
```

*Does the client's retry setting apply?* It does. `client.get`, `client.post` and the other HTTP verb methods reach undocumented endpoints, and options on the client, such as retries, are respected.

**2. A parameter that the types don't list**

```typescript
client.messages.create({
  max_tokens: 1024,
  messages: [{ role: "user", content: "Hello, Claude" }],
  model: "claude-opus-5-6",
  // @ts-expect-error baz is not yet public
  baz: "undocumented option"
});
```

*Will the library reject `baz` before sending?* No. The comment quiets the type error, and the library performs no runtime validation of the request against its type. Extra parameters usually end up in the body for `POST` and in the query for `GET`.

**3. The same comment on a `DELETE` request**

*Is the extra parameter sent?* It is dropped with no warning. The same happens on calls that have no query or body parameters of their own, for example `client.messages.batches.retrieve()`.

**4. A `query` request option on a method that already sends query parameters**

*Are the two sets merged?* They are not. `query` replaces what the method would send, so the method's own parameters must be written into it too.

**5. A `body` request option on `client.messages.create()` that contains only `baz`**

*What reaches the API?* A body with `baz` alone. The option replaces the entire body, which drops `model` and `messages`.